**claude.ai rejects my plugin zip, but `plugin.json` is definitely in there. What's wrong?**

You're probably seeing this upload error:

```text
plugin.json must be at .claude-plugin/plugin.json at the zip root (or inside a single top-level directory)
```

The problem is the archive's layout. claude.ai accepts two shapes: the plugin folder as the zip's single top-level entry, or the folder's contents placed directly at the zip root. The error has two causes. Either the manifest, `.claude-plugin/plugin.json`, is nested more than one folder deep, or the archive holds other files beside the plugin folder. Open the zip, remove any extra wrapper folder and anything sitting next to the plugin folder, zip again, and retry **Add > Upload plugin**.